**Long agent runs keep piling up tokens. How big is the context on the Claude Platform, and what helps when it fills?**

The Claude Platform offers a context window of up to 1 million tokens, which Anthropic positions for more comprehensive and data-intensive use cases.

Two features help manage that space automatically. Compaction summarizes older context when a conversation approaches token limits. Context editing clears tool calls and their results. The difference is in what happens to the material: compaction condenses earlier content into a summary, while context editing removes tool calls and results.